A freelance translator has just linked his Google inbox to Claude and plans to ask for a big cleanup. He is happy for Claude to look around freely, but he wants the final word before anything is sent, moved to Trash, or marked as spam.

With the Gmail connector, the first half is already the default: once connected, Claude searches and reads email without asking. For the second half, he should check three settings before he asks for any change:

- **Permission mode**: if the message box has it, select **Manual**, because in **Auto** Claude can make changes without asking.
- **Tool permissions**: on Gmail's entry in his connectors list, tools that make changes start at **Needs approval**, and he should keep them there.
- **Scheduled tasks**: each task has its own approval mode, so any task that uses Gmail should be **Manual**.